An algebraist reading a run folder notices that new questions appeared while the final write-up was being drafted. He asks whether such follow-ups could multiply without end.

They are capped in `/math-proof:siege`, the multi-agent skill of the math-proof Claude Code plugin, which calls them extra queries. When a draft or refine brief (the instructions for that judge step) allows it, the judge sub-agent may write up to 3 files named `DIR/extra_q{k}.md`. `DIR` is the run directory, and k takes the next unused numbers. A first batch of three would be:

```
DIR/extra_q1.md
DIR/extra_q2.md
DIR/extra_q3.md
```

The whole run has a budget of 10. Once `DIR/extra_q10.md` exists, no more may be written, and the briefs tell the judge so.